Preventing unauthorized use is the reason a commenter may be told they lack permission to trigger Claude on a GitHub issue or pull request. Write access to the repository is the minimum, and anyone below that level cannot start Claude by commenting. This rule belongs to the Claude Code GitHub Action, published at anthropics/claude-code-action, which accepts triggers solely from users holding write permissions.